**An `approved` decision that answered nobody**

An Activity Feed entry with `decision` set to `approved` and `resolved_count` equal to `0` is what a Claude Enterprise organization gets when a connector request block is lifted with no other change. Putting a block in place yields `dismissed`, the value a denial also uses. Nothing in the entry states that a block was involved. Both cases are filed under `admin_connector_request_resolved`.